**Taking a secret back without restarting anything**

An API key was given to several Claude Managed Agents (beta) sessions that are still active, and it should no longer be available to them. It can be pulled out with no restart, though not necessarily at that instant, and the sessions go on running until you interrupt them. A token the agent obtained earlier with that key is still sitting in the sandbox. The control for this job is archiving or deleting the credential, or the whole vault that contains it.